**Our agent needs a broader OAuth scope than the one I set last month. I'll just update `scope` on the existing `wag` credential, yes?**

That won't work, because the fields are immutable. Once a `wag` credential exists in a Claude Managed Agents vault, none of its three fields can be changed: `mcp_server_url`, the optional `scope`, and the optional `aud_tenant`. To change any of them, replace the credential with one that has the values you want.

Before creating the replacement, read the MCP server's documentation, which tells you which optional fields to set. A `wag` credential is the credential type for workload authorization grants, the request-only beta that lets an agent call an OAuth-protected MCP server as itself.